An application instrumented with OpenTelemetry won't see Claude Code's exporter endpoint or headers when Claude Code launches it through the Bash tool. For that application to export telemetry of its own, write the values directly into the command, as below, where `<your-command>` stands for the application. The cause is that Claude Code withholds `OTEL_*` environment variables from processes it spawns, with hooks, MCP servers, and language servers affected too.

```bash
OTEL_EXPORTER_OTLP_ENDPOINT=http://localhost:4317 \
OTEL_EXPORTER_OTLP_HEADERS="Authorization=Bearer your-token" \
<your-command>
```